**Q: My Claude Code hook matches `Edit|Write`, so I assumed it sees every file Claude touches. Yet some new files appeared without triggering it. What am I missing?**

Claude can also create or modify files by running shell commands, and an `Edit|Write` matcher fires only for those two tools. When a hook must see every file change, as with compliance scanning or audit logging, you have two options.

The first is a `Stop` hook that scans the working tree once per turn. The second gives per-call coverage: match `Bash|PowerShell` in addition to the edit tools, and have your script list modified and untracked files:

```bash
git status --porcelain
```

Include `PowerShell` in that matcher, because matching `Bash` alone is not enough. If you care about one specific file changing on disk, a `FileChanged` hook handles that case.